**Python example for setting the compaction threshold?**

*Anthropic Python SDK, Claude Opus 5.6. Where does the token number go?*

It goes in the `trigger` object of a `compact_20260112` edit. Threshold compaction, which summarizes older context when input tokens reach your number, is a beta feature of the Claude Messages API. Call it through `client.beta.messages.create` with the `compact-2026-01-12` beta:

```python
client = anthropic.Anthropic()
messages = [{"role": "user", "content": "Help me build a website"}]
response = client.beta.messages.create(
    betas=["compact-2026-01-12"],
    model="claude-opus-5-6",
    max_tokens=16000,
    messages=messages,
    context_management={
        "edits": [
            {
                "type": "compact_20260112",
                "trigger": {"type": "input_tokens", "value": 150000},
            }
        ]
    },
)
```

Here 150000 matches the default, and you can change it to another threshold of at least 50,000. The `max_tokens` limit also caps the summary. Because Claude Opus 5.6 writes long summaries, set that limit to 16,000 or more.